Lucía runs a Model Context Protocol (MCP) server for a biology lab's experiment logs. Its entry is labelled only `runs`, and researchers keep pasting a sentence into every chat explaining what those files contain.

That explanation belongs on the server. In MCP schema version 2026-07-28, a `ResourceTemplate`, the object that describes a set of resources by URI pattern, has an optional `description` field stating what the template is for. Clients can use it to improve the LLM's understanding of available resources, so it works like a "hint" to the model.

```json
{
  "uriTemplate": "file:///{path}",
  "name": "runs",
  "description": "Daily experiment logs from the lab's incubator runs"
}
```

Lucía returns this template from `resources/templates/list`. Using the text is something clients can do, so how it reaches the model depends on the client.